**Scope of the agent-development skill**

In Anthropic's plugin-dev toolkit for Claude Code plugins, the agent-development skill is meant for creating autonomous agents, defining agent behavior, or implementing AI-assisted agent generation. It covers four system prompt design patterns: analysis, generation, validation and orchestration. It also covers AI-assisted agent generation using Claude Code's own prompt, which the toolkit's README calls "Claude Code's proven prompt", and it sets out validation rules and best practices for agents.